**A third-party tool I want to try has a single settings box labeled "API key" and nothing else. Is it okay to give it a key for Claude?**

Yes, this is the situation a Developer API key exists for. On Claude Platform the key is the fallback credential, meant for places where the two other methods don't work. Those two are signing in with the CLI on your own machine, and Workload Identity Federation in CI or on a server with an identity provider. A tool that requires a key is the standard example of a case where neither one works, so a Developer API key is the correct credential there. For code that can use CLI sign-in or Workload Identity Federation, choose that method first.